`BetaFallbackParam` is one entry in the `fallbacks` chain on a Claude API `/v1/messages` request, the list of substitute models tried after a decline for policy reasons. Its `model` field is required. Four override fields, `max_tokens`, `thinking`, `output_config` and `speed`, set the corresponding parameter for that attempt only, and they are validated as if the request were made to that `model`. Any other key is rejected at parse time. This entry uses a placeholder model:

```json
{"model": "<substitute model>", "speed": "standard"}
```